A managing director at an advisory firm drafts notes and updates in Claude during a live sale process. He keeps leaving the conversation to open the data room's website, check something, and come back, and he would like to stop doing that.

The Claude marketplace listing for Intralinks DealCentre AI addresses this directly. It says the tools of this MCP server (a connector between Claude and a user's deals) together let dealmakers "query, monitor, and drive an active M&A data room from within Claude, rather than switching to the DealCentre web app." The capabilities behind that claim include searching folders, asking questions of the deal's documents, reviewing views and downloads on advisor-side deals, submitting questions on buyer-side deals, and creating document requests for missing materials.